Sofia maintains a codebase in a less common language. She keeps running the compiler herself and pasting its errors into Claude Code, and she would like Claude to see problems and move around the code on its own.

What fits is an LSP server, a language server that gives Claude diagnostics and code navigation for one language. Claude Code plugins can include one as a component.

Her first step is to check whether an official code intelligence plugin already covers the language. If one does, she should install it and write nothing. If none does, she declares the server in a file named `.lsp.json` at the root of her own plugin, then runs `/reload-plugins` or starts a new session. The plugin only sets up the connection, so the server binary must already be on her `PATH`.